**Glossary: what a Message Batch object tells you**

A Message Batch is a group of Messages requests that the Message Batches API of the Claude API processes asynchronously. Four of its properties cover most monitoring work.

**`id`.** This is the handle for the batch, a string such as `msgbatch_01HkcTjaV5uDC8jWR4ZsDV8d`. The list endpoint returns all Message Batches in your Workspace, so it is a way to look up an `id`. That endpoint splits its output into pages, and the Python SDK requests the later pages on its own while you iterate:

```python
import anthropic

client = anthropic.Anthropic()

for message_batch in client.messages.batches.list(limit=20):
    print(message_batch)
```

**`processing_status`.** This field names the batch's current stage. A new batch shows `in_progress`. The value becomes `ended` only when the last of its requests has finished processing, and that is the signal that results are ready. Read it with the retrieval endpoint (`messages/batches/retrieve`), or follow the batch in the Console at https://platform.claude.com/workspaces/default/messages/batches.

**`request_counts`.** This object, also part of the `messages/batches/retrieve` response, holds five numbers. The `processing` number counts requests that are still running. The other four count requests by result type: `succeeded`, `errored`, `canceled` and `expired`.

**`results_url`.** This property is the download location for the batch's results. The Console offers the same results for download, with one condition: your organization's permissions have to allow it.